Seven webhook event types were added to Claude Managed Agents on July 22, 2026, so that applications could be told about lifecycle changes instead of checking for them in a loop. Four of the seven concern environments and three concern memory stores. An application that wants to respond to these changes looks for the `environment.*` and `memory_store.*` event types.